# How to connect Sentry to Claude Code through OAuth

The Model Context Protocol (MCP) lets Claude Code use tools beyond its built-in set, and those tools come from MCP servers. Hosted services such as Sentry, Linear and Notion protect their MCP servers with OAuth, so connecting one has two parts: you register the server's URL, then sign in through your browser. These steps use Sentry. For another service, substitute its URL, which you can look up in the Anthropic Directory or in that service's documentation.

**1. Register the server.** Run this in your terminal, outside a `claude` session. It is the same form of command used for a hosted server with no sign-in:

```bash
claude mcp add --transport http sentry https://mcp.sentry.dev/mcp
```

If you run `claude mcp list` now, `sentry` appears with `! Needs authentication`. Nothing has gone wrong. The status is expected until you complete the next step.

**2. Sign in.** Start a Claude Code session and open the MCP panel:

```text
/mcp
```

Pick `sentry` from the list, press Enter, and choose `Authenticate`. Your browser opens Sentry's sign-in page, where you approve the connection. When you return to Claude Code, the server's status has changed to connected.

**3. Try it.** Ask Claude a question that needs the service:

```text
What Sentry projects do I have access to?
```

Look through the output for tool calls labeled with the server name, `sentry`. That label is the name you chose in step 1, and seeing it shows that Claude is using the server you signed in to.